**`renderVideo()` (Zoom Video SDK for Web, deprecated)**

`renderVideo()` is a deprecated media stream method in the Zoom Video SDK for Web, and `attachVideo()` is the call to use in its place. An app that must still render to a canvas with `renderVideo()` has to pass a canvas that is already in the DOM. One that is created with `document.createElement('canvas')` and never added to the page won't display.

```javascript
// CORRECT: Canvas exists before rendering
const canvas = document.getElementById('my-canvas');  // Already in DOM
await stream.renderVideo(canvas, userId, 640, 360, 0, 0, 3);
```

```javascript
// WRONG: Creating canvas but not adding to DOM
const canvas = document.createElement('canvas');
await stream.renderVideo(canvas, userId);  // Won't display!
```